To trim long sessions, a chess coaching app discards Claude's reasoning from the turns it judges dull, keeping the opening and the latest moves. A diagnosis header then comes back reading `kind=predecessor_missing; pattern=not_applicable`.

A `thinking` block's `signature` records the previous thinking block, which lets preserved thinking on the Claude API run a chain check. Removing a block from the middle fails it with kind `predecessor_missing`, and re-ordering blocks fails it with `predecessor_reordered`, even when the rest of the history is intact.

The replayed thinking blocks must form a contiguous window of the original sequence. The app may drop from the front or from the back, never from the middle. When a strip is forced, it should be deterministic and recorded, so that every later request replays the same result.